Converting a token budget into a word count gives different answers depending on the Claude model. One million tokens is about 750k words on models before Claude Opus 4.7, but only around 555k words (some 2.5M Unicode characters) on the current tokenizer. The gap is roughly 195k words per million tokens, and it traces to the tokenizer that arrived with Claude Opus 4.7.